# Questions and answers: Claude knowledge cutoffs by model name

A knowledge cutoff is the last point in time covered by a Claude model's training data. These questions compare models that share a name.

**Do all Claude Fable models stop at the same date?**
No. Claude Fable 5 was trained on data up until January 2026. Claude Fable 5.1 and Claude Fable 5.2 both extend to June 2026, five months further.

**Is Claude Fable 5.2 more up to date than Claude Fable 5.1?**
Their cutoffs are identical. June 2026 applies to both.

**How far apart are Claude Haiku 4.5 and Claude Haiku 5.5?**
Eleven months separate them. The training data for Claude Haiku 4.5 ends in July 2025, while Claude Haiku 5.5 reaches June 2026, the month it shares with Claude Sonnet 5.5 and Claude Opus 5.5.

**Which model has the oldest training data?**
Among the models whose cutoffs the Claude Help Center lists, it is Claude Opus 3, trained on data up until August 2023. The next earliest is Claude Haiku 4.5, almost two years later at July 2025.

**How wide is the range under the Opus name?**
It stretches from August 2023 for Claude Opus 3 to June 2026 for Claude Opus 5.5. The word Opus alone therefore says little about recency, and the full model name is needed to look up a cutoff.

**What about events after a cutoff?**
Each of these models may be unaware of them. Claude Haiku 4.5, for instance, may not know of something that took place in December 2025.